# Worked example: planning a workshop day at Code with Claude: Extended Tokyo

Consider an independent developer who held an invite to Code with Claude: Extended Tokyo, scheduled for 11 June 2026, and who wanted hands-on practice with agents.

**Step 1: check what the workshops offered.** Anthropic said that they were the same hands-on sessions used to train its own technical staff, adapted for the people attending. The announced topics ran from shipping a first managed agent and giving it memory, through writing evals (evaluations) that move the score and composing multi-agent systems, to a live agent battle.

**Step 2: lay out the sessions.** The schedule included these four workshops, each 45 minutes long and each led by someone from Anthropic:

1. 10:00–10:45, "How we Claude Code," with Jason Schwartz.
2. 11:00–11:45, "Ship your first Managed Agent," with Koki Yoshida.
3. 12:00–12:45, "Agents that remember," with Sam Jiang.
4. 15:00–15:45, "Agent Battle: Mine the most diamonds in 45 minutes," with Liam Plambeck.

None of the four overlapped another, so the developer could plan on all of them.

**Step 3: account for the talks missed.** The 10:00 workshop coincided with talks on the event's Founder and Builder stages that were scheduled for 10:00 to 10:30. Anthropic said that Code with Claude: Extended would not be livestreamed, but that its sessions would be recorded and made publicly available after the event. The developer could therefore plan to watch the recordings of the overlapping talks later.